# Cloud scheduled tasks in Claude Code

A cloud scheduled task is a saved Claude Code configuration that runs automatically. It bundles three things: a prompt, one or more repositories, and a set of connectors. You package them once, and the task reuses that package on every run. The feature used to be called routines, and the earlier name still appears, for example in the address of the management page.

Runs execute on Anthropic-managed cloud infrastructure. When an organization has a self-hosted environment and the task is routed there, it executes in that environment instead. In both cases the work happens away from your computer, which is why a task keeps going after you close your laptop.

What starts a run is a trigger, and there are three types:

| Trigger | What starts the run |
|---|---|
| Schedule | A recurring cadence such as hourly, nightly, or weekly, or a single specific future time |
| API | An HTTP POST to the task's own endpoint, sent on demand with a bearer token |
| GitHub | A repository event such as a pull request or a release |

The feature is offered on Pro, Max, Ultra, Team, and Enterprise plans. You create and manage tasks in the browser at claude.ai/code/routines, or from the Claude Code CLI with this command:

```
/schedule
```

Cloud scheduled tasks in Claude Code are in research preview, and that status holds on Enterprise plans too. Their behavior, limits, and API surface may change. A different status applies to cloud scheduled tasks in claude.ai chat and Claude Cowork: those are generally available on Enterprise plans that have Chat and Cowork unified turned on.